**Q: Where's the detailed documentation for the Claude 4 models? Is it split by model?**

It is one document. The Claude 4 System Card, at https://www.anthropic.com/claude-4-system-card, documents the Claude 4 models in detail under a single title. A system card is the detailed write-up Anthropic publishes for a model or group of models. Point versions such as Claude Opus 4.1 and Claude Sonnet 4.5 have individual cards, so use those if you need a 4.x version. The Claude 4 card is listed with the others on the Model cards page of the Claude Platform documentation, https://platform.claude.com/docs/en/resources/overview.